An internal settings panel at a meal-kit company lets staff pick a model for drafting support replies, and it shows a "thinking on/off" switch beside every choice. The developer refreshing the panel for the current Claude lineup has to decide where the switch still makes sense and what effort level to display.

Adaptive thinking lets the model decide how much to think, steered by the effort parameter. It is always on for Claude Fable 5.2, Claude Opus 5.6 and Claude Sonnet 5.6, so the switch should be removed for those three. Claude Haiku 5.5 supports adaptive thinking too, but it is not marked as always on.

The default effort on the Claude API is `high` for Claude Fable 5.2 and `medium` for Claude Opus 5.6, Claude Sonnet 5.6 and Claude Haiku 5.5. Those values are what the panel should preselect for each model.